**I'm new to this plugin and curious how it's meant to handle a Component View user who wants breakout rooms. Does it go straight to code?**

It clarifies the goal first. The partner-built Zoom plugin in Anthropic's `knowledge-work-plugins` repository has a Component View breakout rooms reference that recommends a two-step answer pattern. If the user is on Component View, the Zoom Meeting SDK web view that uses `ZoomMtgEmbedded`, the first step is to confirm whether they are trying to automate breakout rooms or just use the built-in UI. The second step applies when they need automation: identify the exact SDK version and view, then confirm whether the needed API exists for that view, without assuming it matches Client View (`ZoomMtg`).